A developer who finds animation tiring wants a calmer display for security scans, and his teammate's terminal shows boxes where icons should be.

The `claude-security --tui` view of the Claude Security plugin for Claude Code has settings for both. `CLAUDE_SECURITY_REDUCED_MOTION=1` shows less motion:

```
export CLAUDE_SECURITY_REDUCED_MOTION=1
claude-security --tui --provider anthropic
```

Icons come from the `--nerd-fonts` option, which requires a terminal that uses a Nerd Font. Boxes or question marks mean the font has no such icons, so the teammate can remove that option or set `LC_ALL=C`, which uses only ASCII characters.

Color has two variables. `NO_COLOR=1` shows no color, while `FORCE_COLOR=1`, `2` or `3` selects 16 colors, 256 colors or full color.